Descript, the video editing company, first integrated Claude in mid-2024. The integration served structured AI workflows, features such as "Edit for clarity" and "Create clips" that ran predetermined steps and called a large language model (LLM) through an API inside a fixed pipeline. According to the Descript case study on claude.com, Claude excelled in those workflows at understanding the flow of content and at creating compelling clips from longer videos.